`/litigation-legal:cold-start-interview` is the first run of the `litigation-legal` plugin in Anthropic's anthropics/claude-for-legal repository. The interview writes the house practice profile, which persists across every matter.

```
/litigation-legal:cold-start-interview
```

The resulting configuration is stored at `~/.claude/plugins/config/claude-for-legal/litigation-legal/CLAUDE.md`, and it survives plugin updates.